**Q: Is waiting for a failed request the only way to learn that someone unlinked my app, or can I catch it earlier?**

You can catch it earlier. Anthropic doesn't tell you when a Linked billing customer (Claude Platform OAuth, in beta) unlinks, so you pick when your product finds out:

- **On a refusal:** find the cause of the refused request, and check whether the customer is still linked.
- **Ahead of billing:** check when the customer starts something in your product that bills them.
- **On a schedule:** check every customer, and keep your product's view of who's linked up to date.

The trade-off is timing against volume. More frequent checks reveal an unlink sooner and cost you more requests.